**I'm setting up MCP Tunnels on a single VM with Docker Compose. What folders do I need first, and why does one of them need a strange owner?**

Start an MCP Tunnels (private beta) Docker Compose deployment by creating a working directory with two subfolders and changing the owner of one:

```shell
mkdir -p mcp-gateway/{config,tunnel-data}
cd mcp-gateway
sudo chown 65532:65532 tunnel-data
```

The number 65532 is the non-root UID that the container runs as. `tunnel-data` is bind-mounted into the container, and the `chown` gives the container permission to write there. The setup command later saves its outputs, including the tunnel token and certificates, in that folder, while `config` holds the YAML files for cloudflared and the MCP Gateway.